**Q: What's the full set of calls for managing a memory store itself, not the memories in it? Claude API beta.**

Six endpoints manage the store, all under `/v1/memory_stores`, written with an underscore. The placeholder `{memory_store_id}` is the ID of one store:

```http
POST   /v1/memory_stores                             # Create a Memory Store
GET    /v1/memory_stores                             # List Memory Stores
GET    /v1/memory_stores/{memory_store_id}           # Retrieve a Memory Store
POST   /v1/memory_stores/{memory_store_id}           # Update a Memory Store
DELETE /v1/memory_stores/{memory_store_id}           # Delete a Memory Store
POST   /v1/memory_stores/{memory_store_id}/archive   # Archive a Memory Store
```

An update goes out as `POST` to the store's own path, the same URL that `GET` retrieves and `DELETE` removes. Archiving a memory store is a distinct action, made with `POST` to the `/archive` subpath.